**Exercise with solutions: interpreting a Claude Enterprise role's permissions**

A call to the Admin API's `GET /v1/organizations/rbac_roles/{rbac_role_id}/permissions` with `limit` set to 20 returns these rows in `data`, and `has_more` is `true`:

```json
[
  {
    "type": "rbac_role_permission",
    "resource": {
      "type": "connector_tool",
      "connector_id": "mcpsrv_01WxYzAbCdEfGhIjKlMnOp",
      "tool_name": "search_tickets"
    },
    "action": "use"
  },
  {
    "type": "rbac_role_permission",
    "resource": {
      "type": "organization",
      "organization_id": "12345678-1234-5678-1234-567812345678"
    },
    "action": "capability_access_all"
  }
]
```

*(a) What does the first row say?* It grants the `action` `use` on a `resource` that is one connector tool, identified by `connector_id` and `tool_name`. A resource can also be the organization's product features, a connector OAuth scope, one connector, or every connector.

*(b) How many product features does the role cover?* All of them. The second row is a blanket grant, which the API lists once without expanding it. Counting only features named in other rows would give zero and understate the role's access.

*(c) What changes if the action is `capability_access_all_ga`?* Features labeled beta or research preview drop out, and every stable feature remains.

*(d) Does the role hold `inference_hooks_inspection`?* These rows do not grant it, since only a row naming it does. The blanket row also leaves out model access and the `permission_`-prefixed admin-panel permissions.

*(e) Is the answer to (d) final?* No. Two rows are fewer than 20, but the endpoint omits rows for features that the organization has not enabled, and `has_more` reports that more remain. The response's `next_page` field accompanies `data` and `has_more`, and the tally is complete only after the remaining pages are read.